Pull request creation in Claude Code works either as a single request or as a guided sequence. The single request is a prompt such as "create a pr for my changes". The guided sequence has three prompts: one that summarizes the work ("summarize the changes I've made to the authentication module"), then "create a pr", then one that refines the text ("enhance the PR description with more context about the security improvements"). Whichever route is used, review the generated PR before submitting it, and ask Claude to highlight potential risks or considerations.